A deals pipeline, company records, contacts and proposals make up the sales side of an agency's workspace in Productive. Looking these up or updating them from a chat with Claude is the sales CRM (customer relationship management) capability of the Productive connector, which is listed on the Claude marketplace.